**How the Agent SDK runtimes in commerce-agents reach a platform**

The Agent SDK runtimes in Anthropic's commerce-agents repository run the shopping agent and the merchant agent on the Claude Agent SDK, and they construct no HTTP client of their own. The `claude-agent-sdk` package starts the Claude Code CLI, and the CLI reads its environment variables to select where model calls go: AWS Bedrock, GCP Vertex AI, Microsoft Foundry or an in-house gateway. The Anthropic API is the default when no platform is selected.